The jail in the Claude Cookbooks `pr_review_crew` recipe is a bubblewrap jail with no network and no API key. A shell prefix runs every command inside it. The recipe's own test runs use this same jail. It is one of three containment measures in this Claude Agent SDK recipe, alongside a `PreToolUse` hook and auto mode.